**Finding which value a Claude Tag Bundle request tripped on**

After a refused Bundle change, you don't need to guess which entry was at fault. An access conflict (`repository_read_only` or `repository_writable`) reports its entries under `repositories`. An unavailable plugin (`plugin_not_available`) reports IDs under `plugin_ids`. A clash with another credential (`credential_already_exists` or `credential_host_in_use`) names it under `credential_id`. A former repository name (`repository_renamed`) comes with the replacement under `current_names`, to swap in before resending the list. All of these fields sit inside the response's `error.details` object in the Claude Tag API, a beta for Claude Enterprise organizations.